The active list of a product designer has grown cluttered: one item was due last Tuesday, another has sat there for two months, and a third just says "follow up" without naming anyone or anything. She wants help deciding what to do with them.

Running `/productivity:update` in Anthropic's productivity plugin includes a step called "Triage Stale Items". The `update` skill tells Claude to review the Active tasks in `TASKS.md`, the plugin's markdown task list, and flag three kinds: tasks with due dates in the past, tasks in Active for 30+ days, and tasks with no context, meaning no person and no project. Her three items fit those categories in turn. Claude presents each flagged task to her with the same choices: mark it done, reschedule it, or move it to Someday.